**The `-f` and `-r` checks on a plugin settings file**

The parsing guide of plugin-dev's plugin-settings skill, which covers `.claude/plugin-name.local.md` files for Claude Code plugins, validates the file with two bash tests. `[[ ! -f "$FILE" ]]` catches a file that does not exist, and `[[ ! -r "$FILE" ]]` catches one that cannot be read. Either failure sends a message to stderr with `>&2` and ends the script with `exit 1`.

```bash
FILE=".claude/my-plugin.local.md"

if [[ ! -f "$FILE" ]]; then
  echo "Settings file not found" >&2
  exit 1
fi

if [[ ! -r "$FILE" ]]; then
  echo "Settings file not readable" >&2
  exit 1
fi
```